`~/.srt-settings.json` is the default configuration file of Anthropic Sandbox Runtime (srt), the tool that enforces filesystem and network restrictions on processes at the OS level without a container. The runtime looks at that path unless it is told otherwise. The `--settings` flag, placed before the command to run, points it to a file at a custom path.

```bash
srt --settings /path/to/srt-settings.json <command>
```